**Q: Anthropic's Marketing plugin has seven slash commands, so I figure it has seven skills to match, one per command. Correct?**

No, the counts differ. The Marketing plugin in the repository anthropics/knowledge-work-plugins has seven slash commands but five skills, and the two are listed separately. The skills, each covering one area of marketing know-how, are:

- `content-creation`
- `campaign-planning`
- `brand-voice`
- `competitive-analysis`
- `performance-analytics`

Commands are written with a leading slash, as in `/seo-audit`, and skill names are not. No skill is named for SEO or email, although `content-creation` includes SEO fundamentals.